Ingrid is converting a slow weather-simulation tool so that her MCP server replies at once with a handle and delivers the outcome later. She has started sketching a custom wrapper format for outcomes and wonders how clients would decode it.

No wrapper is needed with the MCP Tasks Extension. SEP-2663 (Final status, created 2026-04-27) says `tasks/get`, the method clients poll, returns exactly what the underlying request would have returned. There are two cases:

- If the request resulted in a JSON-RPC error, the task uses `failed` status and the `error` field MUST contain that error.
- If the request completed with a result, the task uses `completed` status and the `result` field MUST contain that result, even a tool result with `isError: true`.

Ingrid stores the simulation's original outcome unchanged and places it in the matching field. For protocol changes made after the SEP was finalized, the current specification is the authority.